An agriculture analytics startup keeps everything for its crop-report generator in its own cloud account. The developer wants the encrypted record of Claude traffic to land there as well, and has been hunting through the Claude Console for the place to name a bucket.

Customer-owned storage does this. It means storing Sealed Safety Data, which is prompts, responses, and model reasoning encrypted in Anthropic's format, in a bucket in your own cloud account. The bucket that a workspace uses for this is called the Safety data bucket. Enterprise Frontier Safeguards (EFS), which is in beta and open to eligible organizations, requires one.

To set it, the developer opens the workspace's Data retention page in the Claude Console and selects the bucket under **Sealed Safety Data storage**. On Claude Platform the bucket can be in Amazon S3 or Google Cloud Storage.